**Uploaded my own skill and named it "contract-review" in `SKILL.md`. For Anthropic's skills I just write `xlsx` as the ID, so can I write `contract-review` for mine?**

Use the ID that came back from the upload instead. In the `skills` array of a Claude Managed Agents agent (beta), the `type` field decides what kind of value belongs in `skill_id`. With `"anthropic"`, the skill is pre-built and you give its short name, such as `xlsx`. With `"custom"`, the skill was authored in your workspace and you give the `skill_*` ID returned when you created it.

```python
skills = [
    {"type": "anthropic", "skill_id": "xlsx"},
    {"type": "custom", "skill_id": "skill_01AbCdEfGhIjKlMnOpQrStUv"},
]
```

Your contract-review skill follows the second form, with its own `skill_*` ID substituted in.